A researcher with projects on both a laptop and a lab desktop has two moves to make, because each machine holds its own saved work. A phone can't stand in for either, as adding from a phone isn't possible. At every computer where the standalone Claude Science app was used, the researcher fully quits it and goes through the steps at claude.ai/move-claude-science to upload that machine's projects to Claude.